Even a short hop, such as Claude Opus 5.5 to Claude Opus 5.6, can require you to confirm that an agent is saving what its tools hand back. The other Opus starting models (5, 4.8, 4.7, 4.6, 4.5 and 4.1) share the requirement, as do Claude Sonnet 5 and Claude Sonnet 5.5. What triggers the check in the Messages API migration checklist is one feature: it applies to agents that rely on context editing.